To brief a sports editor each morning, an agent opens match reports on sites that build their pages with JavaScript. It currently takes screenshot after screenshot down each story just to get the words.

`get_page_text`, a member of Claude's browser use tool (`browser_toolset_20260801`), returns the page's visible text as plain text and gives priority to the main article content. It suits articles, documentation, and other text-heavy pages. Its one input is an optional `tab_id`, which defaults to the active tab, and your application's executor returns the text in a `text` block.

When Claude needs elements to act on, `read_page` is the member to use, since it tags elements with references. Page text is untrusted input and can contain instructions written to divert Claude. If the pages needed no browser at all, the web fetch tool, which the API runs for you, would be lighter.